**I'd like to try the Code Modernization plugin on the repository we work in every day. Will the first couple of commands leave anything behind?**

Your source files stay as they are: in the Code Modernization plugin for Claude Code, `preflight` (the environment readiness check) and `assess` change no source file. Build output is a different matter. Preflight includes a smoke test that compiles one file and, where there is a build system, restores and builds one small project. That build writes its output wherever your build normally does, so on a live repository you can expect build output in those usual locations after running preflight.